`inferenceModels`, when set in a third-party (3P) Claude Desktop deployment, changed how the Code tab's model menu treats `availableModels` as of v5.11492.0 (2026-11-12). An `availableModels` list in a Claude Code settings file, managed or not, no longer greyed out models in that menu. The exception is when Claude Code's managed settings name a policy helper.